A federation rule for Google Cloud, in Workload Identity Federation (WIF) for the Claude API, references an issuer, matches incoming identity tokens and targets an Anthropic service account. This sample requires the audience `https://api.anthropic.com` plus specific `sub` and `email` claims, and it sets the scope `workspace:developer` with a token lifetime of 600 seconds.

```json
{
  "name": "gcp-inference-worker",
  "issuer_id": "fdis_...",
  "match": {
    "audience": "https://api.anthropic.com",
    "claims": {
      "sub": "104892101234567890123",
      "email": "inference-worker@my-project.iam.gserviceaccount.com"
    }
  },
  "target": {
    "type": "service_account",
    "service_account_id": "svac_..."
  },
  "workspace_id": "wrkspc_...",
  "oauth_scope": "workspace:developer",
  "token_lifetime_seconds": 600
}
```